**Picked an S3 destination two hours ago, `slab/` is empty. Broken?**

*EFS workspace, customer-owned storage. No failure email so far.*

It may be fine. With Enterprise Frontier Safeguards (beta), if you selected the storage destination for the workspace within the last few hours and nothing has arrived under `slab/` or `safeguards-data/slab/`, the change might not have taken effect yet.

Those two prefixes are also how you notice a real failure: send requests and watch for new objects there. Don't wait for an email, and don't rely on the Amazon S3 bucket's status alone. You can still read the status through the Admin API with the Python SDK as one signal among others:

```python
client = anthropic.Anthropic()

storage = client.beta.organization.external_storage.retrieve(
    "estrg_01SDCCSbTxrXDpWc1phhtcfK"
)

print(f"status: {storage.status.type}")
```